A principal investigator asks her staff scientist for one compact picture showing how the distinguishing genes behave across every cluster in their sample.

The staff scientist already has `de_sig`, the table of significant differentially expressed genes from a totalVI model of their CITE-seq data (RNA plus surface proteins). In Anthropic's Bio-Research plugin, the scvi-tools skill's totalVI reference draws this with scanpy's dot plot, using the first 20 significant genes:

```python
sc.pl.dotplot(
    adata,
    var_names=de_sig.index[:20].tolist(),
    groupby="leiden",
    layer="totalVI_normalized"
)
```

`de_sig.index[:20]` takes the first 20 gene names, and `groupby="leiden"` shows them per Leiden cluster. The `layer="totalVI_normalized"` argument reads the normalized RNA that was stored earlier from `model.get_normalized_expression(return_mean=True)`, so that layer must exist before the plot is made.